`user_location` is a setting on the `web_search` tool in Claude Managed Agents that describes an approximate location. Its `type` is `"approximate"`, and it has four optional fields: `city`, `region`, `country` and `timezone`. At least one of the four has to be present. `country` is a 2-letter uppercase ISO 3166-1 code, and `timezone` is an IANA time zone name.

```json
{
  "type": "web_search",
  "name": "web_search",
  "enabled": true,
  "user_location": { "type": "approximate", "country": "US", "timezone": "America/Los_Angeles" }
}
```